# Troubleshooting Claude Tag: Claude does not reply in a Slack channel

**Product:** Claude Tag, which is Claude working as a member of a team's Slack workspace.

**Symptom:** You tagged Claude in a channel and no answer appeared.

**Expected behavior:** After Claude has been added to a channel, tagging it in that channel produces a reply in that thread. It does not matter whether you, a teammate or an admin did the adding.

## Check 1: Has Claude been added to this channel?

Replies to a tag depend on Claude having been added to the channel where you tag it. To add it, enter the following in that channel's message box and then tag Claude again:

```
/invite @Claude
```

## Check 2: Did you look in the thread?

Claude answers in the thread, so open the thread on your message before deciding that nothing happened.

## Check 3: Is Claude turned on for this channel?

When Claude has been invited and tagged and still says nothing, the next step involves another person. Find whoever manages Claude Tag for the channel and ask them to turn Claude on for it. Try your tag again once they have done so.

## After Claude starts replying

Each of Claude's replies has a Configure option underneath it. Selecting Configure opens the settings for that Slack channel, so any reply from Claude gives you a route to them.